**Q: SK Telecom's in-call AI help: any measured improvement?**

Yes. According to Anthropic's case study on SK Telecom (SKT), the quality rating of large language model (LLM) responses in in-call assistance increased by 34% with Claude. The raters were SKT's human agents, so the figure reflects how the customer service staff judged the model's responses. In-call assistance is the job of SKT's In-Call Assist solution, which gives agents real-time document search and answers and delivers relevant information automatically. SKT uses Claude in Amazon Bedrock for its customer service operations, and the 34% gain is one of three headline results that the case study lists.